**`stop_details.explanation` versus `stop_details.category` on the Claude API**

`stop_details.explanation` is display text in a Claude API refusal, which is a 200 response with `stop_reason: "refusal"`. Show it, but don't parse it. Its sibling, `stop_details.category`, is the field meant for program logic, and that logic should accept values it doesn't recognize. When the refusal maps to no named category, the two fields are both `null`, as in this excerpt:

```json
{
  "stop_reason": "refusal",
  "stop_details": {"category": null, "explanation": null}
}
```

That `null` is final. It is not a placeholder for a value that comes later.